A developer for a town council's Windows meeting app is drawing the participant list. Each row needs icons for camera off, no camera at all, and microphone silenced, and she also wants to read what a video source can deliver.

The Zoom Video SDK for Windows has a structure for each need. `ZoomVideoSDKVideoStatus` has two booleans: `isOn` is true when video is transmitting, and `hasSource` is false when the user has no camera. `ZoomVideoSDKAudioStatus` has the booleans `isMuted` and `isAudioConnected`, along with `audioType` of type `ZoomVideoSDKAudioType`. `VideoSourceCapability` describes size and rate, and its `frame` field means frames per second.

```cpp
struct VideoSourceCapability {
    unsigned int width;
    unsigned int height;
    unsigned int frame;  // FPS
};
```

All three are defined in the Windows API reference of the partner-built Zoom plugin in Anthropic's knowledge-work-plugins repository.